The no-commentary instruction raised accuracy for Opus 5.5 at medium effort in the Claude Cookbook's latency eval (November 2, 2026). The desk agent went from 98.4% to 99.5% correct, reported as a significant gain of 1.2 points. The system prompt text was:

```
Write no text outside your tool calls: no plans, notes, summaries or explanations. Nobody reads that text, and the customer waits while you write it. Fill in the recorder call's arguments exactly as the manual asks.
```

The gain may have come from the final sentence, about filling in the recorder tool's arguments, and not from cutting commentary.